An airline caterer's history viewer sorts saved Claude security snapshots by their timestamp text and tests for a missing value by checking whether the JSON key exists. Occasionally two snapshots swap places, and the key test never finds anything missing.

Both behaviors trace back to the format of the Security posture response in Claude Platform's Compliance API (`GET /v1/compliance/organizations/{organization_id}/security_posture`). Every field is always present, and one with no value is sent as `null`, so the test should look for `null`. A time has either no fractional digits or six. As text, `2027-02-09T09:00:02.417305Z` sorts before `2027-02-09T09:00:02Z` although it is later, so times must be parsed first. In Python, with `snapshots` as a list of parsed responses:

```python
from datetime import datetime

snapshots.sort(key=lambda s: datetime.fromisoformat(
    s["evaluated_at"].replace("Z", "+00:00")))

no_value = [c["id"] for c in snapshots[-1]["controls"]
            if c["current_value"] is None]
```